Asked to explain a proposed meeting-intelligence system to colleagues, a solutions architect needs to say how what happens on a call reaches the models that analyze it, and what sits in between.

The architecture in the Zoom plugin's AI Integration guide, part of Anthropic's knowledge-work-plugins repository, has three stages in a line. The first is the Zoom meeting itself. The second is either RTMS, which provides real-time media access, or a bot SDK. The third is the AI/ML pipeline that does the analysis.

The middle stage supplies the data. Audio, video and transcript come from RTMS or the bot SDK and go on to the pipeline. In his explanation, the architect can therefore describe the flow as meeting, then RTMS or bot SDK, then AI/ML pipeline, with those three kinds of media carried by the middle stage.